**Work items that arrive without a per-session secret**

Some self-hosted environments do not issue per-session secrets. When the webhook in the Modal demo of `anthropics/claude-quickstarts` meets a work item lacking one, it force-stops the item and writes `REFUSED` to the log. There is an override that puts the environment key inside the Sandbox so the item can run, which also brings skill downloads back. It is appropriate only where all sessions in the environment trust one another. Enabling it means adding this to the Modal secret:

```
ALLOW_ENVIRONMENT_KEY_IN_SANDBOX=true
```